Distinctiveness, in the Creative Value Lens of Claude Academy's AI Fluency for Creative Work course, is what makes a work unlike any other work. The lens is an analytical tool that names three kinds of value in creative work. Distinctiveness is one of them, alongside Creative Expression, meaning the experience a work produces, and Human Connection, meaning the relationship it facilitates.